Amara, a climate researcher, works in notebooks in VS Code. One cell just threw an error, and she wants Claude to see both the cell and the error, along with a script she changed this morning.

Claude Code 2.1.331 added shortcuts for this to its VS Code extension. In the notebook cell menu, "Add Cell to Chat" attaches a cell with its outputs or error. For the script, she opens the Source Control view, right-clicks the changed file and picks "Add to Chat".

If she prefers typing, the @ file menu also changed in that release. It lists the files of open editor tabs first, with the most recently used on top.